Type hints are mandatory at the company behind a podcast-ad placement agent, so the function that starts a container for each claimed job needs an annotated parameter and the right attribute for each ID.

In the Python SDK for Claude Managed Agents (beta), the self-hosted work poller yields `BetaSelfHostedWork` objects, imported from `anthropic.types.beta.environments`. Three attributes feed the sandbox. `work.id` identifies the work item, `work.data.id` identifies the session, and `work.secret` is the credential that Anthropic issues for that session.

```python
from anthropic.types.beta.environments import BetaSelfHostedWork


async def launch_container(work: BetaSelfHostedWork) -> None:
    env = os.environ | {
        "ANTHROPIC_WORK_ID": work.id,
        "ANTHROPIC_SESSION_ID": work.data.id,
        "ANTHROPIC_WORK_SECRET": work.secret or "",
    }
```

The session ID sits one level deeper than the work ID, under `data`. For the secret, `work.secret or ""` supplies an empty string when the item has none. The value must never be logged and goes only to that session's sandbox.